Versions of a plugin that were added while it was hidden don't stay hidden once members get access to it. In a Claude Team or Enterprise organization, anyone who gains access, whether because the plugin left **Not available** for another value or because their group was given access, can also open the versions that came before the current one. The cause is the scope of the availability setting in **Organization settings**, which covers the entire plugin and can't be limited to one version.